Customers of a moving company often correct themselves: "Sorry, it's the third floor, not the second." The developer of the quoting assistant, which runs on Claude Fable 5.1, goes back and patches the original message so the record reads cleanly.

That patch conflicts with the Claude API's prefix check. A thinking block sent back to the API passes only while three things ahead of it stay the same: the system prompt, the tool list, and every earlier message. After the old message is changed, the thinking blocks that follow it fail, which might or might not cause a 400 error.

The correction should stay where the customer typed it, as a new user turn, with earlier turns unedited between requests. Each assistant turn is stored exactly as returned, thinking blocks included. With the Python SDK:

```python
messages.append({"role": "assistant", "content": response.content})
```